Kakao services that are registered in PlayMCP can be added to a user's toolbox as MCP servers and then used through the Connector. They are not the only option, since a variety of MCP servers can go into the toolbox in the same way. The arrangement has two parts: a user first adds the servers to the toolbox, and the Connector is the means of using them. This account comes from a listing in the Claude marketplace on claude.com, the one for PlayMCP.